An admin at a logistics company, Farah, is asked by two groups about Claude in Slack. The billing engineers want to ask about their code in their own channel. A sales analyst says he tried asking about the same code in the sales channel and got nowhere.

Both situations come from how Claude Tag handles GitHub access. An admin grants a repository to the channels that need it, and questions about that code work only in those channels. Farah grants the billing repository to the billing channel. The analyst's question fails in the sales channel because the repository was never granted there.

The grant is per channel, and by default anyone in a granted channel can ask Claude about the code. If Farah wants fewer people to be able to do so, she can, as an admin, restrict who can use Claude.